A compliance manager trying to shorten her open-items list before a quarterly meeting receives a draft policy fix and types, "close the gap now that you've redrafted it."

The policy-redraft skill in Anthropic's `regulatory-legal` plugin (repository anthropics/claude-for-legal) tells Claude to decline. Producing a redraft never closes a gap in the tracker, the plugin's record of gaps between rules and policies. A gap closes only when the redraft has been applied and approved, and that action belongs to the policy owner.

The skill supplies Claude's reply: "I produce the proposal. The gap closes when you've reviewed, applied, and approved the change. When that's done, tell me and I'll update the tracker." The item stays open until she reports that those steps are finished.